**Q: I'm setting up Claude Code hooks for config changes, instruction loading, and added directories. Do I put file paths in those matchers?**

None of the three matches on a path. Each of these hook events filters on a category:

- `ConfigChange` matches the configuration source: `user_settings`, `project_settings`, `local_settings`, `policy_settings`, or `skills`.
- `InstructionsLoaded` matches the load reason: `session_start`, `nested_traversal`, `path_glob_match`, `include`, or `compact`.
- `DirectoryAdded` matches how the directory was added: `slash_command` or `register_repo_root`.

For example, a `ConfigChange` group with the matcher `project_settings|local_settings` activates for either of those two sources, and an `InstructionsLoaded` group with `compact` activates only for that load reason. Leaving the matcher out fires the hook on every occurrence of the event.